Only the log fields likely to be affected by an event's type should come up as prompts when a matter update is recorded. The full set of candidates is `status`, `stage`, `risk`, `materiality`, `exposure_range`, `next_deadline`, `outside_counsel`, `internal_owners` and `legal_hold`, the last of which may be refreshed, expanded or released. Claude works from this list under the `matter-update` skill of the litigation-legal plugin in anthropics/claude-for-legal.